**Q: Enterprise plan. Every time someone mentions or DMs Claude in Slack, the reply says Claude Tag has been turned off for our organization. How do we fix it?**

That reply appears while the `Enable Claude Tag` switch is off. On an Enterprise plan the switch must be on for Claude Tag, Claude's presence in your Slack workspace, to work; while it's off, every mention and every direct message gets the turned-off reply. The switch sits at the top of the Claude Tag admin page, under Organization settings › Products. On the earlier admin page it is labeled `Enable Claude Tag for your organization`. An Owner can turn it on, and launching Claude Tag during setup also turns it on.